**How to look up the MCP proposals on authorization and client security**

Someone building a Model Context Protocol (MCP) client can read the proposal behind an authorization feature directly. These proposals are called Specification Enhancement Proposals (SEPs).

1. Find the number for your topic. All of these are Standards Track SEPs with the status Final (finalized, reference implementation complete).

| Topic | SEP | Created |
| - | - | - |
| Enterprise identity provider (IdP) policy controls during MCP OAuth flows | SEP-990 | 2025-06-04 |
| URL-based client registration using OAuth Client ID Metadata Documents | SEP-991 | 2025-07-07 |
| Aligning OAuth 2.0 Protected Resource Metadata with RFC 9728 | SEP-985 | 2025-07-16 |
| OAuth client credentials flow | SEP-1046 | 2025-07-23 |
| OIDC-flavored (OpenID Connect) refresh token guidance | SEP-2207 | 2026-02-04 |
| Recommending the issuer `iss` parameter in MCP auth responses | SEP-2468 | 2026-03-25 |

2. Put the number into the path `/seps/<number>` on the Model Context Protocol docs site. The client credentials proposal is at `/seps/1046`, in the same way that SEP-1850 is at `/seps/1850`.

3. Add two more Final Standards Track proposals where they fit. A client that installs local servers has its own proposal: SEP-1024, "MCP Client Security Requirements for Local Server Installation", created 2025-07-22. For the tiering of MCP SDKs, read SEP-1730, "SDKs Tiering System", created 2025-10-29.